Three questions help a Go developer decide how to run tools on the Claude API. Must someone sign off on a call before it happens? Does the program need its own custom logging? Is execution conditional, for example a refund tool that runs only for some orders? A yes to any of them points to a manual loop, where the application executes tools itself. When every answer is no, the Go SDK's beta tool runner, `BetaToolRunner`, is the recommended choice, unless async tools are involved, which it doesn't support.